**Q: What key do I need for Create Plugin, and how fast can I call it?**

Create Plugin (`POST /v1/organizations/plugins`) in the Claude Plugins API accepts an Admin API key with the `write:plugins` scope. The rate limit is 60 requests per minute per organization.

That allowance does not belong to Create Plugin alone. All Plugins API requests that create, change, or delete something share the same 60 per minute, and the count is kept for the organization. If one job uploads new Plugins while another deletes old ones, both draw on the same limit, so pace a bulk upload with your other write traffic in mind. The Plugins API is available to Claude Enterprise organizations only.